**Our tools all follow a `verb_noun` naming scheme. May I declare the async wait tool as `wait_for_job`, and mark it for caching?**

The name is fixed, but caching is allowed. In the Claude API `tools` array, the wait tool, which lets Claude wait for an async call's result, always has `type` set to `wait_20261101` and `name` set to `wait`. The smallest valid entry is:

```json
{"type": "wait_20261101", "name": "wait"}
```

Two fields are optional. `cache_control` works as it does on any tool, and `max_wait_seconds` gives the longest that one wait can last. You need a model that supports async tools. If you already have a custom tool named `wait`, rename it: it doesn't count as the wait tool, and `tools` can't hold both.